**I'm completely new to this. If I add Windsor.ai for E-commerce to Claude, how do I get my shops hooked up in the first place?**

The plugin has a skill for that, named `ecommerce-get-started`. Its job is to set up Windsor.ai for E-commerce and get you to a first answer. It does this by signing in to the Windsor.ai e-commerce MCP server, which is the server that the plugin works through, and by connecting sources such as Shopify, Amazon Seller Central, WooCommerce, BigCommerce and Klaviyo. The same skill also covers reconnecting those sources, so it applies to an account that needs linking again as well as to a first-time connection.